A platform engineering manager at a regional hospital network wants an assistant in Slack to help her team with deployment questions. She assumes that any agreement the hospital has with Anthropic would cover it. Claude Tag, the Claude app that works in Slack channels, fits the team's engineering work, but her assumption is wrong: Claude Tag is not covered by Anthropic's Business Associate Agreement (BAA).

The hospital can still use Claude Tag for work that doesn't involve protected health information (PHI). The condition is that Claude Tag is configured so PHI never enters anything Claude can read, which means no PHI in a channel, a direct message, or a connected tool within its reach. Her team's deployment discussions qualify as long as they stay PHI-free. Any task that would put PHI in front of Claude is ruled out.